**Same-name skills, plugins, servers, and memory notes during an import**

Suppose you've already saved a skill on your new computer, and your old computer had a skill with the same name. Bringing your data over leaves the new computer's skill unchanged, and the same holds for a plugin, a local MCP server, or a memory note whose name matches. In Claude Desktop connected to Claude for Government, importing an export zip file is additive, and no existing data is overwritten.